**Q: Advisor tool and HIPAA: yes or no?**

No. The advisor tool is not HIPAA eligible. Its HIPAA status and its zero data retention (ZDR) status are separate, and they differ: the tool is eligible for ZDR, with restrictions for Covered Models such as Claude Opus 5.6, while its HIPAA status is "Not eligible." Qualifying for ZDR therefore doesn't make the feature HIPAA eligible. The feature in question is the beta tool of type `advisor_20260301`, which lets a faster executor model consult a higher-intelligence advisor model mid-generation on `/v1/messages`.